**Session budgets are unavailable on Amazon Bedrock**

Session budgets are a Claude Managed Agents feature described for the Claude API, and the Amazon Bedrock beta doesn't include them. You can't attach a budget to a session there. The replacement is work done in your own application, which tracks the `usage` field of each session. C# and Go name that field `Usage`. An application ported from the Claude API that relied on budgets needs this tracking added.